**Web search, web fetch, computer use, browser use: cache levels affected**

Web search, web fetch, computer use and browser use do not all reach the same depth of the Claude API's prompt cache, which is ordered `tools` → `system` → `messages`. Toggling web search or web fetch invalidates two levels, system and messages. Computer use and browser use act through screenshots, whose presence affects the messages cache. The difference between the two pairs is the system level, which the web tool toggles invalidate.